**Q: I've got retrieval working, but I'm unsure how to word the prompt that hands Claude the question and the retrieved passages. Is there an example to copy?**

The Claude Cookbook's retrieval augmented generation (RAG) guide, published July 2, 2024, has one in its basic pipeline. The question goes in `<query>` tags and the retrieved context in `<documents>` tags:

```python
prompt = f"""
You have been tasked with helping us to answer the following query:
<query>
{query}
</query>
You have access to the following documents which are meant to provide context as you answer the query:
<documents>
{context}
</documents>
Please remain faithful to the underlying context, and only deviate from it if you are 100% sure that you know the answer already.
Answer the question now, and avoid providing preamble such as 'Here is the answer', etc
"""
```

The closing lines tell Claude to stay faithful to the context, to deviate only when 100% sure it already knows the answer, and to skip preamble.